**Q: We deploy on Vercel and monitor with Datadog. Does the claude-code-setup plugin have MCP servers in mind for those?**

It does. The claude-code-setup plugin, in the anthropics/claude-plugins-official repository, includes the claude-automation-recommender skill, and that skill keeps a reference file called `mcp-servers.md` on MCP (Model Context Protocol) servers, which connect Claude to external tools and services. Vercel MCP appears there under cloud infrastructure as best for Vercel deployment and configuration. Datadog MCP is listed as best for APM, logs and metrics. Both entries consist of a single "Best for" line, without the table of example situations that servers such as Sentry MCP get, and neither Vercel nor Datadog has a row in the file's quick-reference table of detection patterns.